A reporting job that sorts Claude organization roles by age crashes on one row. Its author, a business intelligence analyst, had assumed that every role came with both dates filled in.

In the response of the List Compliance Roles endpoint of the Claude Compliance API (`GET /v1/compliance/organizations/{org_uuid}/roles`), each role has two time fields. `created_at` is the creation timestamp and `updated_at` is the last-updated timestamp. Both are date-time strings in RFC 3339, a standard text format for timestamps, and either one can be null:

```json
{
  "created_at": "2025-03-12T18:22:41.123456Z",
  "updated_at": "2025-03-14T09:05:17.456789Z"
}
```

The fix has two parts. He checks each field for null before parsing it, and he uses a parser that accepts RFC 3339 values with fractional seconds like these. His report then places roles without a date at the end of the list.